Priya had just joined a small studio and was reading through the design plugin from Anthropic's knowledge-work-plugins GitHub repository before installing it. In the plugin's files she kept meeting phrases that began with two tildes, and she wondered whether they were typos or a product she had never heard of.

They are placeholders. Plugin files write `~~category` to stand for whatever tool the user connects in that category. `~~design tool`, for example, might mean Figma, Sketch or any other design tool with an MCP server, the kind of connector through which the plugin reaches outside tools. If Priya connects Figma, `~~design tool` refers to Figma. A colleague who connects Sketch reads the same files, and for him the same placeholder refers to Sketch.